**Which tools does the Crustdata plugin expose for finding people? I need exact names.**

The Crustdata plugin for Claude, a B2B contacts, prospecting and recruiting plugin in the Claude marketplace, includes these people search tools:

```
crustdata_people_search_db_v2
crustdata_people_search_live_v2
crustdata_people_search_semantic
crustdata_people_search_researchers
crustdata_people_search_developers
```

All five share the prefix `crustdata_people_search_`. Watch the endings when you write them down: `crustdata_people_search_db_v2` and `crustdata_people_search_live_v2` carry a `_v2` suffix, while the tools ending in `semantic`, `researchers` and `developers` have no version suffix.